**Hybrid search in a RAG pipeline**

Hybrid search, as taught in Claude Academy's "Claude with Amazon Bedrock" course, is a retrieval approach for retrieval-augmented generation (RAG) that uses two search methods at once. A user's question goes through semantic search, which relies on vector embeddings, and through lexical search, which uses BM25. The two searches run in parallel, and their results are then merged into one list. Vector search contributes semantic understanding and BM25 contributes precise keyword matching, so the combined pipeline delivers more accurate results.